Over SSH or inside tmux, Claude Code may be unable to tell whether the terminal supports hyperlinks. Releases older than v2.1.217 responded by drawing a session's pull request badge as plain text in agent view, the research-preview list of background sessions. Version 2.1.217 changed that default and rendered the badge as a hyperlink even without detected support. Anyone who wants the badge shown as plain text sets `FORCE_HYPERLINK=0`.